Text already rendered on a user's screen stays valid when a streamed Claude API answer is refused midway and handed to another model. Under the server-side fallback beta, received events are never withdrawn, and the retry arrives on the same stream. The client sees the current block close, then an empty-bodied marker made of only `content_block_start` and `content_block_stop`, then the second model's continuation. The handover isn't guaranteed for requests carrying a schema, which might end in the refusal here. The delta-free marker is the `fallback` block.